# Worked example: signing a Zoom RTMS connection for a webinar

Suppose an app has just received a `webinar.rtms_started` webhook and wants to open a Zoom RTMS stream, which delivers media over WebSockets. This example follows the RTMS connection reference of the Zoom Plugin, a partner-built Claude plugin in Anthropic's knowledge-work-plugins repository that helps plan, build and debug Zoom integrations.

**Reading the payload.** The webinar webhook is one of three that start an RTMS connection; the others are `meeting.rtms_started` and `session.rtms_started`. Each time, the app pulls out `server_urls`, the stream ID and one identifier, produces a signature, and only then connects to the signaling WebSocket.

**Choosing the identifier.** A webinar is signed with `meeting_uuid`, exactly as a meeting is. The reference states explicitly that `webinar_uuid` is not the field to use. Video SDK is the product that differs, since it uses `session_id`. One expression picks the right value from any product's payload:

```javascript
const idValue = payload.meeting_uuid || payload.session_id;
```

For this webinar the expression yields `meeting_uuid`.

**Computing the signature.** Three values are joined with commas in a fixed order: client ID, the identifier just chosen, and stream ID. That string is hashed with HMAC-SHA256, the client secret serves as the key, and the digest is encoded as hex:

```javascript
const crypto = require('crypto');

function generateSignature(clientId, idValue, streamId, clientSecret) {
  const message = `${clientId},${idValue},${streamId}`;
  return crypto.createHmac('sha256', clientSecret).update(message).digest('hex');
}
```

The client secret is absent from the message text and acts only as the HMAC key. Had the webhook come from a Video SDK session, the function would be unchanged and `idValue` would hold `session_id`.